**Changing async tools on a scheduled deployment**

*I know `async_tools` can't be changed on a Managed Agents session after creation. Does that mean I have to delete and rebuild my scheduled deployment to turn it on?*

There's no need. Scheduled deployments in Claude Managed Agents accept the `async_tools` field on both create and update, so you can change it on the deployment you already have. Each run's session copies the deployment's value, which means your change applies from the next run. A session from an earlier run keeps the setting it was created with, because the field is create-only on sessions. Once enabled, the agent in each new run can keep working while its tool calls are in progress.